# What the MCP Skills Extension adds to the protocol

SEP-2640, the Skills Extension proposal created on 2026-04-23 and now Final, serves Agent Skills (directories of agent instructions built around a `SKILL.md` file) through MCP's existing Resources primitive. Its footprint on the protocol is three methods. It brings no further methods, no new message types and no schema changes.

| Method | Purpose | Which servers implement it |
| - | - | - |
| `skills/list` | Enumerates the skills a server serves | Every server declaring the extension |
| `skills/get` | Returns one skill's entry by URI | Every server declaring the extension |
| `resources/directory/read` | Lists the direct children of a directory resource | Servers that also declare `directoryRead` |

Declarations control when each call is sent. A client issues `skills/list` or `skills/get` only once it has seen the server declare the extension. A client written before the extension existed never sends either one. The directory method has a second gate, the `directoryRead` capability setting, so a server that omits that setting never receives `resources/directory/read`.

These rules make mixed deployments work. When the server lacks the extension, it has no `skill://` resources to expose, and existing clients notice no difference. When the client lacks it, any `skill://` resources on the server look like ordinary resources, which is an accurate view, because each file in a skill is exposed as an MCP resource.

The SEP text is a historical record of the design as accepted. Later protocol changes are not reflected in it, and the current MCP specification and its changelog are authoritative.